Unsolicited manuscripts pour into a literary agency, where an assistant on the Claude API sorts them with an inbox tool. The tool returns each raw email body, so nothing tells Claude whether a line like "send the contract now" came from a colleague or from a stranger.

The application's code should say where third-party text came from, and it adds that statement to the tool result that passes the text on. In Python, the tool's function can prefix a label:

```python
def label_email(body: str) -> str:
    return f"This text is the body of an email from an outside sender.\n\n{body}"
```

The labeled text then goes in the call's `tool_result` block. A label lowers the risk of indirect prompt injection, where instructions embedded in outside text try to redirect Claude, but it doesn't remove that risk. Sending a contract still needs an approval check in the agency's own code.